**`system` and `tools` in a threaded beta tool runner**

`system` and `tools` stay fixed from turn to turn while the beta tool runner is on a message thread, the beta Claude Messages API feature that it uses by default in SDK releases with the thread helper, on supporting platforms. Code that modifies them mid-run has two choices: create another runner, which means another thread, or create the runner with the thread off (Python `tool_runner(..., thread=False)`). When earlier conversation carries over, models such as Claude Opus 5.6 treat its `thinking` and `redacted_thinking` blocks as invalid, and a 400 can follow unless the blocks are left out.